**I maintain an MCP client and I'm trying to understand sampling. What do servers use it for, and is there a required way to show it on screen, like a chat panel or a modal?**

Servers use Sampling in the Model Context Protocol (MCP) to implement agentic behaviors: it allows LLM calls, made through the client, to occur nested inside other MCP server features.

No particular layout is required. The protocol doesn't mandate a user interaction model, so you can expose sampling through whatever interface pattern suits your application. Whichever you pick, there SHOULD always be a human in the loop who is able to deny sampling requests. Keep in mind that Sampling is deprecated as of protocol version `2026-07-28`, and new implementations SHOULD NOT adopt it.